# How to give a Claude Managed Agents agent access to outside services

These steps cover credentials and network reach for an agent in Claude Managed Agents (beta) that talks to MCP servers, APIs, command-line tools and the web.

**1. List each service and how it authenticates.** Separate MCP servers from plain APIs and CLIs, because the second group has its own recommended path.

**2. Store credentials in a vault.** A vault holds secrets for agents, including MCP authentication and the API keys that CLIs and SDKs need. The available credential types are:

- `mcp_oauth`
- `static_bearer`
- `environment_variable`

**3. For a non-MCP API or CLI, choose `environment_variable`.** Suppose the agent runs a vendor's CLI that needs an API key. Save the key as an `environment_variable` credential. The secret is substituted at egress, meaning as the request leaves for the outside service.

**4. Fall back to a custom tool when that doesn't fit.** Self-hosted sandboxes, where tools execute in your own infrastructure, are one such case. Define a custom tool for the call and let your host application hold the secret, perform the request and send the tool result to the session.

**5. Review the environment's networking.** An environment set to `limited` networking has an `allowed_hosts` list. That list extends to the `web_search` and `web_fetch` tools, so include the hosts you expect those tools to reach.

The SDK adds the `managed-agents-2026-04-01` beta header automatically on `client.beta.vaults.*` and `client.beta.environments.*` calls.